No second spreadsheet is created when Anthropic's initiating-coverage skill values a company. The valuation calculations go into the existing Task 2 model, `[Company]_Financial_Model_[Date].xlsx`, as four new tabs covering the discounted cash flow (DCF), sensitivity analysis, comparable companies and a valuation summary. The written side is a single markdown document named `[Company]_Valuation_Analysis_[Date].md`. "1 markdown file + 4 tabs added to existing Excel" is the whole delivery, with no completion summary or additional document. These rules govern Task 3 of the skill in the financial-services GitHub repository.